Project managers at a translation-free design studio want two widgets beside each agent run: a running spend figure and a history of setting changes. The developer planned to add up usage by hand and to diff full session objects.

Claude Managed Agents has an event for each widget. `session.usage` is a snapshot of the session's cumulative usage and tracked list cost. Since it is cumulative, the newest snapshot replaces the previous figure; adding snapshots together would overcount.

`session.updated` fires when a session update changed at least one field, and it carries only the fields that changed, so it is already the diff. A field that is missing from the event was left alone. Removing the budget is reported explicitly as `budget: null`, which the history can render as "budget removed". When the widget displays a budget, the amount is in cents: "500" is $5.